**Choosing a side for service account workspace membership**

Listing, adding or removing the link between a service account and a workspace is possible from either end in the Anthropic Python SDK's beta namespace, and both ends use the type `BetaServiceAccountWorkspaceMember`. Reading or editing one such membership is possible only from the workspace end. For the three shared operations beginning at a service account, use `client.beta.organization.service_accounts.workspaces`. For all five operations, including `retrieve` and `update`, use `client.beta.organization.workspaces.service_accounts`.

```python
# client: an Anthropic Python SDK client; params: request parameters
member = client.beta.organization.workspaces.service_accounts.update(
    service_account_id, workspace_id=workspace_id, **params
)
```